Copying briefs by hand from an agent's output into Notion has become a Monday chore at a drone-inspection company. The developer responsible wants the agent to publish the page itself.

In Claude Managed Agents, the Field monitor quickstart reaches Notion through an MCP server, and the connection takes two linked entries in the frontmatter of `agent.md`:

```yaml
mcp_servers:
  - name: notion
    type: url
    url: https://mcp.notion.com/mcp
tools:
  - type: agent_toolset_20260401
  - type: mcp_toolset
    mcp_server_name: notion
```

The entry under `mcp_servers` declares the server: its name is `notion`, its type is `url`, and its address is `https://mcp.notion.com/mcp`. The `mcp_toolset` entry under `tools` adds that server to the agent's tools. What ties them together is the name, since `mcp_server_name: notion` repeats the server's `name`. She adds both entries, and if she renames the server later, she changes the value in both places.